`claude_code_self_hosted_runner_session_queue_wait_seconds` reports how long sessions waited for a runner. Claude Code 2.1.346 added it to the `/metrics` of each self-hosted runner. The runner also gained a daily log warning that starts 30 days before the environment secret expires, and a metric with the secret's expiry time. One more addition was a log line that says what to do when a session can't start because git has no credentials.